The bill for a homework-help service keeps climbing, and its one backend engineer has only an afternoon to spare. Every student turn sent to the Claude API repeats the same grading rubric and chat history.

Prompt caching fits this pattern. A repeated prefix is read from the cache at a small fraction of the input price, and setup takes little work. There are two easy routes. With automatic caching, the platform places the cache breakpoints for her, so she doesn't choose the positions herself. Otherwise, she can open the project in Claude Code, which ships with the Claude API skill, and enter a single prompt:

```text
/claude-api add prompt caching to this integration
```

The skill adds caching to the integration she already has.